How many people are talking right now? Lena, who builds tools for a panel-discussion producer, wants her Windows app to print that number during a Zoom meeting.

The Zoom Windows Meeting SDK reports this through `onUserActiveAudioChange`, a callback on the audio listener interface `IMeetingAudioCtrlEvent`. The callback receives an `IList<unsigned int>*` of active audio users. The Zoom plugin's architecture guide turns that list into a speaker count:

```cpp
void AudioEventListener::onUserActiveAudioChange(IList<unsigned int>* plstActiveAudioUser) {
    if (!plstActiveAudioUser) return;

    int count = plstActiveAudioUser->GetCount();
    std::cout << "[AUDIO] Active speakers: " << count << std::endl;
}
```

The example checks the pointer for null first and returns if there is no list. It then calls `GetCount()` and reports the result as the number of active speakers. Lena registers the listener on the audio controller with `SetEvent`, and the SDK calls the method when the event occurs.